**I turned on `fallbacks: "default"`. Do I now have to make my schemas work on post-5.5 models too?**

*My schemas use OpenAPI's `nullable`, and I heard newer models reject it. I'm calling Claude Haiku 5.5 through an alias.*

That setting doesn't force the work on you. When a request carries a structured outputs schema, `fallbacks: "default"` won't take it from Claude Haiku 5.5, or any Claude 5.5 or earlier model, to a later one. A model alias won't either. Only naming the later model in `model` or in a `fallbacks` entry moves the request.

What you heard about `nullable` is right, though. Models numbered 5.5 or lower accept most keywords that aren't part of JSON Schema, while later models return an error, so avoid depending on it.